**True or false? Five claims about refusal recovery on Claude Platform**

Fallback is the practice of passing a refused Claude API request to another model. Decide whether each claim holds, then read the answer.

**1. "After my code retries a refused request on a second model, the next turn goes back to the first model."**
False. In Claude Platform's pattern for retrying on another model, the conversation remains with the second model after the retry.

**2. "Refused requests in a batch are retried with another batch."**
True. You find them by reading through the first batch's results, then submit them in a second batch that goes to another model.

**3. "When the Claude API rejects the credit token on a fallback credit retry, the application has no way forward."**
False. A fallback credit retry is a retry that carries a credit token, and the API can reject that token. The application recovers by stepping down through simpler retries.

**4. "During that recovery, the only thing that matters is getting an answer."**
False. The step-down retries must also avoid running server tools twice. A second execution of server tools is the pitfall in this situation, and the step-down pattern is designed to prevent it. Recovery code that produces an answer but repeats a server tool run has not followed the pattern.

**5. "With server-side fallback and streaming, the model I requested is always the model that answered."**
False. Another model may take over while the response is in progress. An application that streams with server-side fallback can determine which model answered, and it should rely on that whenever it reports or records the model.